`ModelHint.name`, the model name an MCP server suggests for sampling, does not tie the client to that provider. The client MAY map the string to a different provider's model name or to a different model family, as long as the substitute fills a similar niche. For example, `gemini-1.5-flash` could match `claude-3-haiku-20240307`. `ModelHint` is deprecated as of Model Context Protocol version 2026-07-28.